**Changing a plan from a hook**

Hooks in the Claude Agent SDK usually modify a tool call by returning `updatedInput` from a `PreToolUse` callback. Changing the plan in an `ExitPlanMode` call has its own method when the call's input names a plan file: write the new plan to that file. The input field that names it, and the condition for this method, is `planFilePath`.